**Q: I've used the Meetings module of `@zoom/rivet` and now need Phone. Am I right that the modules are laid out in roughly the same way?**

Yes. The Rivet Reference Map in the partner-built Zoom plugin for Claude (repository anthropics/knowledge-work-plugins) says that each module of Zoom's Rivet JavaScript package generally exposes the same kinds of things:

- one or more `*Client` classes
- an `*Endpoints` wrapper class
- an `*EventProcessor`
- the receivers `HttpReceiver` and `AwsLambdaReceiver`
- shared option, type and error surfaces

The asterisk marks a naming pattern, standing for the part of the class name before the suffix. Note the word "generally": the map describes the usual layout across modules, so confirm the exact classes in the TypeDoc reference at https://zoom.github.io/rivet-javascript/modules.html.